A screenwriting assistant runs on Claude Fable 5.2 and falls back to Claude Opus 5.5 when the primary model is unavailable. The developer set strict error handling and expected an alert if the fallback lost context, but no alert ever fired.

No model released earlier than Claude Fable 5.2 and Claude Mythos 5.2 can read their `thinking` blocks. Moving from them to Claude Fable 5.1, Claude Opus 5.5 or an earlier refusal-fallback model is a downgrade: the API leaves the unreadable blocks out of that call and returns 200. That happens with `prefix_mismatch_behavior` at `"error"` as well as `"drop_block"`, since the setting concerns history edits and the model check has no error option.

To detect the loss, the app sends the preserved-thinking beta header and looks for `thinking_dropped` entries with reason `model_binding_mismatch`. The client's `messages` array isn't edited, so the blocks remain in its stored history.